The Zoom for Claude connector supports meeting preparation and follow-through as well as search. Its Claude marketplace listing says users can generate agendas, capture notes, identify action items, and follow up. For the follow-up, the listing names three inputs drawn from the Zoom meeting: the transcript, the summary, and the shared materials.